**When your own Claude Code setting can't override a key**

If a key keeps its value no matter what you write in your user, project, or local files or pass with `--settings`, your organization may have set it. Two narrow openings remain: some such keys can be changed for a single session with a flag like `--model`, and a few security-sensitive keys accept a stricter value from a lower level. The organization's level arrives by `managed-settings.json`, an MDM policy, or server-managed settings, ranks above every other level, and is called managed settings in Claude Code.